Tomás runs the chat agent for a furniture shop. His delivery-tracking specialist now sits behind a tool call, and several eval tasks got worse. He wonders whether to patch it or go back to the old arrangement.

Anthropic's single-agent-loop-kit sets an order for this in step 4 of its skill, "Keep a subagent, called as a tool". When the variant scores worse, the traces are read first, and a fix is recommended from what they show. If the person agrees, the fix is made and the eval is rerun as the next variant. If the score is still worse after the fix, the recommendation changes to reverting to the handoff, where the main agent passes the conversation to the subagent, and a note in `PLAN.md` records what the tool version lost on. Tomás makes the call at each check-in.